**IT briefing: what Claude for Manufacturing connects to**

**Support status.** Anthropic's Claude for Manufacturing plugin is a reference implementation. It is not actively maintained or monitored, it does not accept contributions, and issues and pull requests may not receive a response. It is provided AS IS, without warranty.

**Connectors.** The plugin works with four connectors once they are connected. MCP below stands for Model Context Protocol.

| System | Where it is enabled | Notes |
|---|---|---|
| Microsoft 365 | Claude's connector settings | Documents, mail and the export folder |
| Oracle NetSuite | Claude's connector settings | Read and write; the sign-in picks the account, so no account ID is entered |
| Infor M3 | Claude's connector settings, as a custom connector | Uses the MCP server address from the company's Infor administrator; the plugin only reads from it |
| Autodesk Fusion | Declared in the plugin's `.mcp.json`, then switched on in the Fusion desktop app | Local server |

NetSuite and Infor M3 are alternatives. They are the two enterprise resource planning (ERP) options, and a plant connects one. Fusion is the only connector that the plugin declares.

**Fusion specifics.** The user enables Fusion MCP Server under *Preferences → General → API*. It needs Fusion open with a document, and `FUSION_MCP_PORT` has to be set if the port was changed from 27182.

**Requests to expect.** Any other system, such as a maintenance system (CMMS), manufacturing execution system (MES), historian, quality system or planning tool, arrives as a scheduled export into a folder until it is connected. When a user says "connect our CMMS" or names a system, the `custom-connector` skill writes setup steps or an export specification for IT.